A customer support bot for a phone carrier tries to save money by switching Claude's reasoning on for tricky turns and off for simple ones within the same chat. After the change, the developer sees that the cached conversation history keeps missing.

The switching is the cause. In the Claude Messages API, the `thinking` parameter has a `type`, such as `"adaptive"` or, on models that accept it, `"disabled"`. When the thinking type differs from one request to the next, cached messages miss the prompt cache.

Holding the type steady across the conversation avoids that miss:

```python
thinking={"type": "adaptive"}
```

Adaptive thinking already does much of what the toggle was for. Claude thinks little or not at all about a one-fact question and at length about a hard one. For a single unusual turn, the developer can steer thinking from the prompt.